`permission_policy` accepts `{"type": "auto"}` in Claude Managed Agents (beta), and in the API you must set it yourself because no toolset defaults to `auto`. On the agent toolset or an MCP toolset, place it in `default_config` to cover every tool or in a `configs` entry to cover one. A custom tool takes it in its definition. In Python:

```python
{
    "type": "agent_toolset_20260401",
    "default_config": {"permission_policy": {"type": "auto"}},
}
```

Amazon Bedrock differs: an agent or MCP toolset sent without a policy gets `auto`, or `always_ask` where `auto` isn't available.